**International entities handled by a local agent**

Where a local filing agent or registered office agent runs an international entity's compliance, a prompt to follow up with that agent replaces an independently calculated deadline. Anthropic's entity-compliance skill (claude-for-legal, corporate-legal plugin) therefore directs Claude to ask about such an agent, note the name, and also ask about group-level obligations like beneficial ownership registers, economic substance filings or country-by-country reporting. The `--report` mode then shows these entities in their own group. The marker that sends them there is `agent_managed: true`.

```
🌐 AGENT-MANAGED ([N]):
  [Entity] / [Country] / [Filing type] — managed by [local agent]; confirm status directly
```